**Q: Am I right that a skill made with build-agent in Anthropic's Small Business plugin should be tested on the same case I already did by hand?**

Yes. The build-agent skill's gotchas file tells Claude not to skip the test run: it should run the new skill against the case you walked through and show both results. An owner who hasn't seen the skill reproduce a known-good answer will check its output manually every time, which saves nothing, and will eventually stop running it.

In the file's example, the skill finds the same 6 discrepancies in June's file, plus a 7th at USD 61 on the Meridian file that the owner skipped. Claude asks, "Was that deliberate, or worth adding to the rules?" That question is how the skill gains a rule it was missing.